No retry follows a failed sandbox launch in the claude-quickstarts demo that runs Claude Managed Agents sessions inside NVIDIA OpenShell sandboxes. A missing gateway, a sandbox image the gateway is unable to locate, and a policy refused by OpenShell are examples of problems that end this way. Each makes the host-side script exit with a non-zero status, and the `ant beta:worker poll` process that claimed the work item then stops it. The script in question is `on-work.sh`, which the poller calls through its `--on-work` flag.